**Outside counsel management in Claude Cowork**

Companies that hire external law firms, known as outside counsel, need to know whether those firms bill according to the company's guidelines and whether each matter stays within budget. Claude Academy lists a legal workflow for this job, outside counsel management, which runs in Claude Cowork and is listed at 10 minutes. Its purpose is to surface off-pattern billing entries and budget drift before the call with a firm's relationship partner.

The workflow depends on connectors, which let Claude work directly with the systems a legal team already uses. The user adds one connector for each tool Claude should use and controls the permissions and access. Three connectors are suggested: iManage, NetDocuments and Microsoft 365.

Two of them feed the analysis. iManage provides matter files, budgets and invoice history, so the comparison of spend against budget (the variance check) runs against the system of record. NetDocuments provides matter workspaces and billing detail, so off-pattern entries are checked against the company's guidelines instead of a sample.

Connecting the matter system determines how complete the review is. When Claude pulls data directly through the iManage or NetDocuments connector, the review takes in every matter and every invoice. A review built on a spreadsheet covers only the items that made it into that spreadsheet.